**Q: I just installed Claude for Manufacturing. What does the morning-plant-pulse skill put on screen, and where is that layout defined?**

The morning-plant-pulse skill, part of Anthropic's Claude for Manufacturing plugin in the GitHub repository anthropics/claude-plugins-official, produces a dashboard called the Operations Command Center. The page has four parts: a header, a Today panel, a Trend panel and a footer.

Three files share the definition. The skill's `reference/operations-dashboard.md`, loaded at step 3, describes only the page and what each panel holds. The mechanism, meaning how the dashboard is found, the tool calls and the fallback, is in the plugin's `shared/live-dashboard.md`. House style and the named page components are in `shared/artifact-style.md`. The plugin's README calls it a reference implementation that is not actively maintained.